Lab protocols at a brewery's quality-control department are kept in an offline records system with no web pages at all. To get cited answers from Claude, a developer started making up addresses like `https://fake.local/protocol/17`, assuming a link was mandatory.

The invented links are unnecessary. In a `search_result` block, the Claude Messages API content type for citable documents, the required `source` field is a string that doesn't have to be a URL. Any stable string works, including an internal identifier such as `kb://article-1234`. Each citation carries the `source` and `title` that the developer provided, so the app can use the identifier to open the matching record.

```json
{
  "type": "search_result",
  "source": "kb://protocol-17",
  "title": "Yeast Viability Check",
  "content": [{"type": "text", "text": "Sample each tank before pitching."}],
  "citations": {"enabled": true}
}
```

The value should stay stable, so a record's permanent ID is a good fit.